**My Ruby code still passes `betas:` to `client.models.list` after the upgrade and nothing raises. So I can leave it alone?**

Don't leave it. In the Claude Ruby SDK for API version `2026-10-21`, `client.models.list` and `client.models.retrieve` no longer take `betas:`. Passing the keyword produces no exception, yet the `anthropic-beta` header is not set from it, so the request goes out without the beta you asked for.

Call the beta namespace to have the header sent:

```ruby
# Before
page = client.models.list(betas: [beta])

# After
page = client.beta.models.list(betas: [beta])
```

Since no error will lead you to these calls, search your code for `betas:` passed to `client.models`. The beta methods return `Anthropic::Beta::BetaModelInfo` where the others return `Anthropic::ModelInfo`.